**We're a Nuxt shop. I assume the web guide in the Zoom plugin's Video SDK skill only has React examples?**

No, Vue/Nuxt is covered as well. The `build-zoom-video-sdk-app` skill, part of the Zoom plugin for Claude in the anthropics/knowledge-work-plugins repository, describes the Zoom Web Video SDK as JavaScript/TypeScript, and its web guide starts at `web/SKILL.md`. Two example files sit under that guide. One, `web/examples/react-hooks.md`, deals with the official React hooks library. The other, `web/examples/framework-integrations.md`, holds integration patterns for Next.js and for Vue/Nuxt, so that is the file a Nuxt team would open.